Half the standard price is what Messages API requests cost on Claude Platform when many of them are grouped into a single batch and processed asynchronously. A developer with a large set of requests to run, such as a collection of product descriptions to summarize, can get this rate through the feature called batch processing.